# Two ways to run Claude on Google Cloud

Claude is offered on Google Cloud through two separate platforms, and their names are easy to confuse. **Claude Models on Google Cloud (Anthropic managed)** is operated by Anthropic. Google's Vertex AI is the other one, and Anthropic's documentation calls it **Claude Models on Google Cloud (Google managed)**. A statement about what Vertex AI supports says nothing about the Anthropic-managed platform.

The correct baseline for the Anthropic-managed platform is the first-party Claude API. A feature's availability there carries over unless the feature is on a specific list of exceptions, which includes fast mode, MCP tunnels, self-hosted sandboxes and user profiles.

The exceptions come in different strengths. MCP tunnels are a plain no: the Anthropic-managed platform does not support them. Other features are *unconfirmed*, meaning that nobody has verified them either way. Thinking block-binding controls (`thinking.block_binding` with `input_transformations`) and Managed Agents webhooks both fall in this group. For an unconfirmed feature, check whether its documentation page names this platform. If it has no page, or the page doesn't name the platform, treat the feature as unconfirmed and test it before depending on it.

OpenTelemetry tracing has a conditional status. Destinations for API spans are available on the Anthropic-managed platform only if the API tracing documentation page names the platform.

To evaluate a feature, a developer therefore first checks which of the two Google Cloud platforms the project uses. For the Anthropic-managed one, the next step is the exception list, and a feature absent from it has its first-party Claude API status.